Two details help when reading a model's benchmark result: which build was tested, and whether another model stepped in to answer any attempts. For Anthropic's runs dated September 24, 2026, reported in its Claude Platform cost and intelligence guide, the build was a pre-release one and the number of attempts handled by a fallback model was zero. The model in those runs was Claude Sonnet 5.5.